"Err on the side of maximizing parallel tool calls rather than running too many tools sequentially." That line ends a system prompt for Claude 4 and later models, recommended when default parallel tool use (multiple tool calls per response) falls short. The same prompt starts with "For maximum efficiency, whenever you perform multiple independent operations, invoke all relevant tools simultaneously rather than sequentially. Prioritize calling tools in parallel whenever possible." The whole text is wrapped in `<use_parallel_tool_calls>` tags.